**Q:** My manager wants a savings estimate for our Claude API bill based on the list of problems I flagged in our system prompt. How do I turn those findings into dollars?

**A:** You can't get there from the list alone. A prompt audit, the review done early in an eval-driven cost-reduction search, identifies what is wrong with a prompt. It says nothing reliable about what those flaws cost, and the prompt may not be where your spend comes from. Only measurement answers that: run the cleaned prompt on your eval with the model held fixed and compare its cost with the current configuration. Until that comparison exists, present the findings to your manager as defects whose price is unknown.